**Examples of MCP Working Groups?**

Four are named in SEP-1302, the Model Context Protocol governance proposal created on 2025-08-05: Registry, Inspector, Tool Filtering and Server Identity. A Working Group, in that proposal, brings the community together on a specific SEP (an MCP proposal), a themed series of SEPs, or an officially endorsed Project.

For contrast, the same proposal lists topics such as Security in MCP and Auth in MCP as examples of Interest Groups, which collect problems through discussion. SEP-1302 is Final and preserved as a historical record, so these are the examples given at that time, and later changes aren't reflected in it.